**Need a budget line for running Opus-class moderation on 1B short posts monthly. What number goes in the spreadsheet?**

Put in $180,500 USD per month, and label it an estimate. That is Anthropic's figure for moderating 1 billion 100-character posts with Claude Opus 5, and the figure for Claude Opus 4.8 is identical.

Input accounts for most of it. The posts come to 28,600 MTok (million tokens), which at $5.00/MTok is $143,000. Output comes to 1,500 MTok, which at $25.00/MTok is $37,500. The output total assumes that 3% of posts are flagged and that each flagged post produces 50 tokens.

Actual costs might differ. For comparison, the same workload on Claude Haiku 5.5 is estimated at $3,610 USD per month.